**Decision guide: matching a request to a Codacy skill in Claude Code**

The Codacy plugin for Claude Code contains six skills: codacy-analysis-cli, codacy-cloud-cli, codacy-code-review, configure-codacy, configure-codacy-cloud and setup-coverage. The questions below cover three of them, following the descriptions in the plugin's Claude marketplace listing.

**Do you want to look something up on Codacy Cloud?** That job belongs to codacy-cloud-cli, which works through the Codacy Cloud CLI, a command-line tool. The things it can query are repositories, issues, security findings, pull requests, tools and patterns. Its stated triggers are broad, since the description says to use it whenever the user mentions Codacy or asks about code quality metrics.

**Are you reviewing a pull request?** A request to review a PR, or to check what a pull request introduced, matches codacy-code-review. This skill enriches the review with Codacy data on quality issues, security findings, coverage and duplication. Pull requests and security findings appear in the descriptions of both this skill and codacy-cloud-cli. The difference lies in purpose: codacy-cloud-cli queries them on Codacy Cloud, while codacy-code-review supplies Codacy data for a code review.

**Does the Codacy configuration need to fit your project?** Choose configure-codacy. It discovers the project's stack, enables the right tools and patterns, and runs analysis. Noise reduction is part of the same skill, and one way it cuts noise is by disabling patterns that are irrelevant or noisy.